Because the people an ad reaches are scrolling, body text has to be short. Under 40 words is the figure Claude is given for the body of an ad on most placements. That guideline appears in the ad copy reference used by the ad-manager skill, one of the skills in the Small Business plugin that Anthropic publishes in the anthropics/knowledge-work-plugins GitHub repository.